**Troubleshooting: a colleague cannot open a Claude project**

This entry covers classic projects on Claude Team and Enterprise plans. Check the causes below in turn.

**The project is private and the colleague was never invited.** With General access set to "Only people invited", only the creator has access by default. Other members cannot reach the chats, project knowledge or artifacts without an explicit invitation.

**Someone removed them.** A member holding "Can edit" permission can open a private project's "Share" menu, click the role to the right of a person's name and select "Remove access". The removed person can then no longer reach the project or its content.

**Their group membership changed.** Group sharing is in beta on Enterprise plans, and access through it tracks the group. Leaving the group ends access unless the person has another route in, and deleting the group ends the access that it granted. Someone who joined only moments ago is added automatically, but changes can take up to five minutes. If the group itself was just made visible, it may take a few minutes to appear in the sharing picker.

**They belong to a different organization.** Groups can span child organizations while a project remains scoped to its own, so a group member must also be a member of the project's organization. The group's visibility setting is not the cause once a project is shared, because it governs only who can find the group in the picker.

**Sharing was turned off for the whole organization.** Public projects then become private, and people who had access only because the project was public lose it. Turning sharing back on leaves those projects private.